**What intent.md changes compared with the traditional SDLC**

`intent.md`, the proto-spec in Anthropic's AI-native SDLC playbook, lets the originator of an idea brainstorm with Claude and write the result down in their own terms. In the traditional software development lifecycle, that person has to convince a product team member to write the idea up with them or for them. The idea then moves through backlog entries, user stories, story points, and refinement meetings, with ownership transferring at each handoff. What reaches engineering is several steps removed from what the originator meant. In the AI-native version, repeat processes are encoded via skills.